Bringing a member into a workspace is a POST to /v1/organizations/workspaces/{workspace_id}/members, and viewing the membership is a GET on that same URL. The first yields one `*anthropic.BetaWorkspaceMember`, while the second yields a `*pagination.Page[anthropic.BetaWorkspaceMember]`. Go programs using the Anthropic SDK make these beta calls with `client.Beta.Organization.Workspaces.Members.Add`, which accepts `anthropic.BetaOrganizationWorkspaceMemberAddParams`, and `client.Beta.Organization.Workspaces.Members.List`, which accepts `anthropic.BetaOrganizationWorkspaceMemberListParams`.

```go
// body is an anthropic.BetaOrganizationWorkspaceMemberAddParams
member, err := client.Beta.Organization.Workspaces.Members.Add(ctx, workspaceID, body)
page, err := client.Beta.Organization.Workspaces.Members.List(ctx, workspaceID, anthropic.BetaOrganizationWorkspaceMemberListParams{})
```